**A gateway that returns 503 or a redirect when Claude Tag tests it**

When a gateway can't get to `https://identity.anthropic.com` to fetch the signing keys, it may answer with 503, and that is the usual explanation for this status. A gateway might instead redirect an empty `POST` sent to its bare address. Either response counts as a failure, since redirects aren't followed and only the two expected results pass: a 401 or 403 rejection and a 2xx acceptance. These rules belong to the connection check in Claude Tag's **Connect a gateway** dialog, under Federated agent access.